**To drop machine-generated events from my Compliance API report, is excluding `system_actor` enough?**

Not entirely. In the Activity Feed, each activity's `actor.type` says who or what performed it. `system_actor` marks automated background processing by Anthropic systems, acting without a user or customer credential. Its `service` field names the automated process when known and is nullable.

Some automation is attributed differently: processes that Anthropic runs on a user's behalf can appear as `user_actor` for that user rather than as `system_actor`. Those entries survive your filter. A `user_actor` activity does not always mean the user took the action, so avoid labeling everything left in the report as performed by a person.